**Q:** Reviewing a PR for our Go service. The author hand-rolled a `for` loop that calls Claude, executes the requested tools and sends results back. I assumed that's just how it's done in Go. Should I approve it?

**A:** Ask first whether the hand-written loop is needed. The Anthropic Go SDK includes `BetaToolRunner`, used through the `toolrunner` package, which runs that tool use loop automatically. It is the recommended choice over a manual loop, with the caveat that it is in beta.

A manual loop still has its place: when a person must approve a tool call before it runs, or when you need custom logging or conditional execution. If the PR does none of those things, suggest the runner. The author creates it with `client.Beta.Messages.NewToolRunner` and gets Claude's final response from `runner.RunToCompletion`.